**Does a long prompt count against the same per-minute token limit as a long reply on the Claude Messages API?**

Not since November 20, 2024. On that date Anthropic updated the rate limits for the Messages API and replaced the tokens per minute limit with two new ones: input tokens per minute and output tokens per minute. Input tokens are what you send to Claude, and output tokens are what Claude generates. A workload with long prompts and short answers therefore weighs on the input limit, while one that generates long reports from brief instructions weighs on the output limit. Track the two numbers separately when you plan capacity.